Reducing the damage from idle connection timeouts on Claude API calls is possible on some networks by turning on TCP socket keep-alive. In a direct API integration, the developer sets that option. There is also a client that handles it already and that additionally checks each non-streaming Messages API request, validating that it is not expected to run beyond a 10-minute timeout. Both safeguards come with the Anthropic SDK.